A vice president who supervises two junior analysts wants every call with a target company prepared in the same order. He asks what sequence Claude follows when it uses `dd-meeting-prep`, a skill in the private-equity plugin of Anthropic's anthropics/financial-services repository.

The skill lays out a five-step workflow:

1. **Meeting Context**: ask the user about the meeting type, attendees, focus, existing knowledge and concerns.
2. **Generate Question List**: organize questions by priority and topic.
3. **Benchmarks & Context**: provide relevant benchmarks for each key topic.
4. **Red Flags to Probe**: flag specific areas to dig into, based on what is known.
5. **Output**: produce a one-page meeting prep document.

Context comes first, and later steps depend on it. The structure of the question list depends on the meeting type, and the red flags come from what is already known about the company.